**Choosing the model for Claude Code's background work**

The model that Claude Code uses for background functionality can be set with the same variable that pins the `haiku` alias, `ANTHROPIC_DEFAULT_HAIKU_MODEL`. One value therefore covers both the alias and the background work. A configuration may also contain `ANTHROPIC_SMALL_FAST_MODEL`, whose value is the name of the Haiku-class model for background tasks; that variable is marked deprecated. Under the `env` key of `settings.json`, the setting applies to every launch (placeholder ID shown):

```json
{
  "env": {
    "ANTHROPIC_DEFAULT_HAIKU_MODEL": "your-haiku-model-id"
  }
}
```